`inference_geo` is the data residency parameter, and it is supported on Claude Models on Google Cloud (Anthropic managed). Its default is `"global"`. Setting it to `"us"` gives US-only inference at 1.1x the price, and the value has to be set on each request:

```json
{ "inference_geo": "us" }
```

The workspace's geo settings on this platform are read-only.